A vendor invoice saved as a PDF or an image can be turned into a bill by uploading it while working with Claude. Bills and vendors can also be added or updated right in the conversation. Both abilities belong to Melio, the Claude marketplace plugin that connects a Melio account to Claude so that users can take action in that account.